**Q: Say yesterday's call turned out badly. Does the morning-note skill from anthropics/financial-services have any guidance on handling that?**

It does. The morning-note skill, part of the earnings-reviewer agent plugin in Anthropic's repository, advises that a wrong call be acknowledged in the next morning note. Its exact wording is: "If you're wrong, own it in the next morning note — credibility matters more than being right every time." The reason is the skill's own position that credibility outranks a perfect record. The same skill also asks for opinionated notes, regarding those that only summarize news without a view as useless.